"It changed my sampling settings, so can I trust the result?" The question came from a developer of a subtitle-editing assistant on Claude Sonnet 5.5, after she ran the preserved-thinking migration probe. This script replays captured Messages API requests to see which `thinking` blocks no longer match the conversation before them.

The result holds. Besides adding the beta header `thinking-binding-controls-2026-08-01` and the `block_binding` field, the probe makes a fixed set of changes and prints each one. It caps `max_tokens`, turns `stream` off unless asked and sets `tool_choice` to `none`. It sets `temperature` to 1 and removes `top_p` and `top_k`. The thinking type becomes `adaptive`, whether the capture had none or used `enabled`, `between_tools` or `disabled`.

All of these sit outside the prefix that the preserved-thinking check compares, so none alters its verdict. Her `system`, `tools` and `messages` went out exactly as captured.